**Data types for key timestamps and status in the Compliance API**

A value such as `"2019-12-27T18:11:19.117Z"` in a key record from Anthropic's Compliance API is a date-time string, so a parser should read it as text in that format and not as a number. When the Get effective organization settings endpoint lists Compliance API keys under `api_keys`, two fields take this form: `created_at` and `expires_at`. A key's active status is instead a JSON boolean, for example `true`, carried in the field `is_active`.